**We're sketching an agent that runs code server-side, fetches web pages and talks to our MCP servers. The whole company is on Google Cloud, so can I build it on the Google managed Claude offering?**

Not with those built-in pieces. Claude Models on Google Cloud (Google managed), which Google runs within Agent Platform, omits three server-side tools: code execution, web fetch and advisor. Agent Skills, the MCP connector and programmatic tool calling are unavailable too, and so is Claude Managed Agents.

Tool use in general does work there. The supported tools include bash, browser use, computer use, memory, text editor and web search. Keep the two web tools apart when planning: web search is supported on the Google managed offering, while web fetch is not.